A consultant setting up a small trial of the Claude for Office add-in wants a handler that serves per-user settings and wonders what to decide first. This handler is the bootstrap endpoint, a hosted HTTPS GET service that returns JSON when the add-in starts. The `/claude-for-msft-365-install:bootstrap` command in anthropics/financial-services tells Claude to ask two things before writing any code.

One question is the platform: Lambda + API Gateway, Cloud Function, plain Express, or something else. The other is where per-user config lives, either inline in the handler or read from a store. The command describes the inline option as fine for a pilot, which matches the consultant's trial. An answer such as "plain Express, config inline" settles both questions.